**Q: My understanding is that whatever Claude does in Voltn gets logged, and that the log shows it came from the connector. Have I got that right?**

You have. The Voltn connector's listing in the Claude marketplace says that every action is recorded in Voltn's audit trail. It names two details that the record includes: the connector's identity and the originating IP address. Because the claim covers every action, it applies to things such as renaming a file, creating a folder or revoking a share through Claude. The record is kept in the audit trail of Voltn itself, the European file sharing and collaboration platform that the connector gives Claude access to.